**Q: Cleared reminders cost no tokens, so there's no downside to sending one after each tool call on any model, right?**

The token part is correct, but frequency matters on one model. Claude Sonnet 5.5 might ignore a turn-scoped reminder that follows every tool result, so send reminders less often on that model.

A turn-scoped reminder is a `role: "system"` message with `clear_at: "next_user_message"`, appended after the `user` message that carries the `tool_result` blocks. The model receives it only until a later user message exists. On Claude Sonnet 5.5, append it after some rounds of tool results rather than all of them, and leave the earlier copies unchanged in `messages`. The feature belongs to the Claude Messages API, is in beta, and requires the `mid-conversation-system-clear-at-2026-08-21` beta header.